**Automatic context compaction in the Anthropic Python SDK**

An agent that calls tools in a loop keeps adding tool results to its conversation history, and every later request carries that history as input. Context compaction replaces the accumulated history with a short summary so that the task can go on. The Claude Cookbook tutorial "Automatic context compaction" (November 24, 2025) demonstrated the SDK-based form, which is turned on with the `compaction_control` parameter and requires Python 3.11 or higher and Anthropic SDK 0.74.1 or later.

Once token usage passes a configurable threshold, the SDK takes these steps:

1. It injects a summary prompt as a user turn.
2. Claude writes a summary inside `<summary></summary>` tags. The tags guide the model and are not parsed.
3. The SDK clears the conversation history.
4. Work resumes with the summary as the only context.

Clearing is a real loss of detail. In the tutorial's customer service example, full classifications, knowledge base search results and drafted replies were thrown away, so the agent handling ticket 5 no longer held the complete tool results from tickets 1-4. The gain is that input stays bounded: it resets at each compaction, where it would otherwise pile up to 100k+ tokens as more tickets are processed.

The tutorial likened this to the habits of a human support agent, who resolves a ticket, records it briefly, closes it and picks up the next one. Such a person does not leave every knowledge base article and full draft open while working on new tickets.

For Opus 4.6, server-side compaction is recommended instead, since it needs no SDK-level configuration. The SDK-based method is useful with older models, or when a different, cheaper model should do the summarizing.